**Q: Which `desktop` policy keys need a minimum version on the Claude apps gateway server?**

These Claude Desktop keys and values in a `gateway.yaml` policy's `desktop` block depend on the Claude Code version running on the gateway server:

- **v2.1.260 or later:** `userPluginMarketplacesEnabled` and `userPluginUploadsEnabled`.
- **v2.1.281 or later:** `blockReadsOutsideWorkingDirectories`, `disableBypassPermissionsMode`, `configRecheckIntervalMinutes`, `sshClientPath`, the `required` value of `microsoftAuthBroker`, and the `continuousAccessEvaluation` field of a Microsoft 365 `managedMcpServers` entry.
- **v2.1.293 or later:** `sshTransport`.

The server version is only one side. Claude Desktop on members' machines also has to be a release that reads the key, and Claude Desktop's managed configuration reference lists the first release for each one.